**Explaining the pause and keeping what users care about**

Users of a Claude chat application notice a pause while the app requests a summary of their conversation, and an indicator such as "Summarizing conversation..." tells them why. What survives afterwards depends on the summary prompt, so a technical support chat, a tutoring session and a brainstorm each call for their own wording that preserves the relevant domain details. These points are among the production considerations that the November 2025 Claude Cookbook gives for manual chat-loop compaction in Python.